**I'm fairly new to RPG Maker MZ and I don't really code. I assume a tool like Living World Kit Lite only looks at plugin scripts and answers in programmer jargon. Is that right?**

No on both counts, going by what oasis-b states in the Claude marketplace listing. Plugins are only one of six areas that Living World Kit Lite for RPG Maker is said to cover in an MV or MZ project. The full list is events, switches, items, maps, the database and plugins. The listing also says that Claude's explanations come "in the words of the editor," meaning the vocabulary of the RPG Maker editor that you already use to build your game.